A sandboxed thread on Windows that takes on a different token and then creates a socket is not seen as the `srt-sandbox` account by Anthropic Sandbox Runtime (srt)'s network filters, since the filtering engine ties each connect to the token in effect at socket creation. Nor do the filters match traffic a system service carries for the process. Other processes on the machine are left unrestricted, because the rule is keyed only on the sandbox account. That rule is srt's Windows Filtering Platform (WFP) BLOCK filter.